# Design note: what Claude Tag can draw on inside a Slack group DM

A Slack group DM is a direct message among several people. When Claude Tag works in one, its resources come from a few defined places.

**Workspace and organization settings.** Claude uses the connections, instructions, and repositories that an admin set for the workspace and for the organization. It acts with its own service accounts.

**Nothing from a single channel.** A connection that an admin attached to one channel doesn't apply in a group DM.

**No layer of its own.** A group DM lacks the Configure page that a channel has, so members can't add instructions or connections specific to it. Forking a thread from a group DM isn't possible either.

**Personal connectors, one person at a time.** Where personal connectors in channels are on for your organization, Claude can use the connectors on your claude.ai account for a task you ask for, after you allow it. Only your own requests use them, so a colleague's request in the same group DM doesn't run through your connectors.

**Separate memory.** Claude keeps notes for the group DM, and those are the only notes it reads there. The workspace notes are outside its reach in both directions: Claude doesn't read them in a group DM and doesn't add to them.

Two questions help when planning a task for a group DM. Is the connection it needs set for the workspace or the organization, or only for one channel? If it's a personal connector, does the request come from the person whose claude.ai account holds it?